**Q: I'm reviewing how our team refers to Claude models in config. What concepts should I understand about naming and versions, and does one string work on every platform?**

Three concepts make up Claude's identification and versioning scheme: model IDs, aliases, and pinned snapshots. Anthropic explains how each works in its guide "Model IDs and versioning".

A single string won't cover every platform. The model ID for Claude Opus 5.6 is `claude-opus-5-6` on the Claude API, Microsoft Foundry, Claude Platform on AWS, and Claude Models on Google Cloud (both Google managed and Anthropic managed). Amazon Bedrock (bedrock-runtime) uses `global.anthropic.claude-opus-5-6`. If your team deploys to Bedrock as well as another platform, store the ID per platform.